**Seeing when a message was sent in the Claude Code chat panel**

Send times for messages are displayed by default in the Claude Code extension for VS Code, starting with v2.1.284. If they seem to be absent, check whether the window uses the **New Look** design of the chat panel, because there most of the times are revealed by hovering. The option that shows or hides these times is `claudeCode.showMessageTimestamps`.